**Q: The federation rule endpoints want an "org:admin" OAuth token. Where do I get one of those?**

There are two routes to an OAuth access token with the `org:admin` scope for the Claude API's federation rule endpoints. The first is to log in from the command line and request that scope:

```
ant auth login --scope org:admin
```

The second is to obtain the token from a workload identity federation (WIF) rule. A token from either route works for the calls under `/v1/organizations/federation_rules`, such as creating, listing, updating or archiving rules. An Admin API key is not a substitute, because these endpoints do not accept Admin API keys.